**Got a 400 listing skill versions. How do I tell what went wrong?**

*My handler only looks at the HTTP status. Are there specific failures for this call that I should branch on?*

Status alone won't separate them. The Claude API's List Skill Versions endpoint (`GET /v1/skills/{skill_id}/versions`) can return two specific error codes, and both arrive with HTTP status 400:

- `claude_code_key_creator_not_member`
- `organization_on_hold`

To find out which one you hit, parse the response body and read `error.details.error_code`. These two are in addition to the general HTTP errors that any method of the API can return, so keep a fallback branch for failures that match neither code.